**Every month I'd have to re-explain our cutoff and the spikes we already know are fine. Can Claude Cowork hold on to those?**

It can. In Claude Cowork's cloud cost anomaly workflow, create a project from your working folder, which is the folder containing the billing CSV, the tag-to-team mapping and last month's report. With the project in place, your cost thresholds, such as flagging lines more than 20% over trend, and your known-okay exceptions persist from one month to the next. The same folder is the one you give Claude access to in the Claude desktop app, and it is where each anomaly report gets written.